# Worked example: summarizing a Bedrock session in Python

The beta Create Session endpoint of Claude Managed Agents on Amazon Bedrock (`POST /anthropic/v1/sessions`) responds with a `BetaManagedAgentsBedrockSession`. The function below takes that JSON as a Python dictionary and prints a summary.

```python
def summarize(session):
    print(session["type"], session["id"])
    print("archived:", session["archived_at"] is not None)
    print("creator recorded:", session["created_by"] is not None)
    print("has budget:", session.get("budget") is not None)

    multi = session["agent"]["multiagent"]
    if multi is None:
        print("single-threaded")
    else:
        print("roster:", [a["name"] for a in multi["agents"]])

    for r in session["resources"]:
        if r["type"] == "memory_store":
            print(r["id"], r["memory_store_id"], r["access"])
            print(r["name"], r["description"] or "(no description)")
            print(r["instructions"] or "(no instructions)")
```

The first line prints `session` and an ID that starts with `sesn_`, 64 characters at most. `archived_at` is null for a session that is not archived, and `created_by` is null when no creator was recorded. The object also offers `created_at`, `environment_id`, `metadata`, `outcome_evaluations` and `resource_arn`.

The budget line uses `.get()` on purpose. `budget` is the enforced spend ceiling, and "no budget" can appear either as null or as a missing field.

For a single-threaded agent, `multiagent` is null. In other cases it is a resolved `type: "coordinator"` object, and `agents` lists the full definitions that the coordinator may spawn as session threads.

Each memory store entry has a resource `id` beginning with `sesrsc_` and a `memory_store_id` of the form `memstore_...`. Its `access` is `read_write` or `read_only`, with `read_write` shown if the request set nothing. `instructions` is per-attachment guidance and may be null. `name` and `description` were copied from the store at session creation, and a store without a description yields an empty string.